# The `anthropic_beta_tunnels` Data Source: Arguments and Results

The Anthropic Terraform provider, installed from the Terraform Registry address `anthropics/anthropic`, manages an Anthropic organization and its Claude Managed Agents resources as code. The provider is public beta software, and breaking changes that require configuration updates may occur as development continues. One of its data sources, `anthropic_beta_tunnels`, lists tunnels. A tunnel here is an object with an Anthropic-assigned hostname through which matching MCP (Model Context Protocol) server URLs are routed.

## What goes in

None of the three arguments is required.

| Argument | Type |
|---|---|
| `betas` | List of String |
| `include_archived` | Boolean |
| `max_items` | Number |

An empty block is therefore a complete configuration:

```hcl
data "anthropic_beta_tunnels" "all" {}
```

## What comes out

Results arrive in a single read-only attribute named `items`. It is a list of nested objects, one for each tunnel returned. Every object carries five attributes, all of type String and all read-only: `id`, `display_name`, `domain`, `created_at` and `archived_at`.

Two of these five identify a tunnel, and they serve different purposes. The `id` is the tunnel's unique identifier and begins with the prefix `tnl_`. The `display_name` is meant for people: it is a human-readable name between 1 and 255 characters long, and it is null when no name has been set. A configuration that labels tunnels by `display_name` has to allow for that null value, whereas `id` is the attribute documented as unique.